The `ant` CLI on Windows can be installed inside Windows Subsystem for Linux (WSL), using the curl command:

```bash
curl -fsSL https://platform.claude.com/install/ant.sh | sh
```

One caution applies to this setup for the Claude API's command-line tool. If the developer signs in with the CLI inside WSL, their application code should run inside WSL as well, so that it finds the sign-in.